**Does Anthropic's "From Claude Code to an AI-native SDLC" webinar give you one overall maturity score to aim for?**

It does not. The on-demand webinar, presented by Anthropic's Applied AI team, teaches how to rate each stage of the software development lifecycle (SDLC) separately. Its wording for the topic is "How to rate each stage of your lifecycle separately, without chasing a single maturity score." An engineering organization following this approach gives every stage a rating of its own, and no combined number serves as the target.